`skills` is an array on each agent version in the example response of List Agent Versions, the Claude API's beta Managed Agents endpoint. Every entry has `skill_id`, `type` and a string `version`. The example shows `type` as `"anthropic"` and as `"custom"`:

```json
"skills": [
  {"skill_id": "xlsx", "type": "anthropic", "version": "1"},
  {"skill_id": "skill_011CZkZFNu9hAbo3jZPRgTmx", "type": "custom", "version": "2"}
]
```